**I added a `Write(...)` deny rule for `legacy/`. That should satisfy the code-modernization preflight, shouldn't it?**

It won't. Check 7 of the `modernize-preflight` command, which tests whether the legacy source is protected from edits, does not count a `Write(...)` rule, because file writes are matched through `Edit`. It looks in each `permissions.deny` list for an `Edit` rule covering everything under `legacy/`. These forms qualify:

- `Edit(legacy/**)`
- `Edit(./legacy/**)`
- `Edit(**/legacy/**)`
- `Edit(/legacy/**)`, in project files only, since a leading `/` in user settings anchors at `~/.claude`
- an absolute `Edit(//…/legacy/**)`
- a broader `Edit` deny